Noor works across two monitors and overlooks the notices Claude Code sends while she is in another window. She would like them forwarded to her own alert script. Separately, she wants something to run while the assistant's reply is appearing on screen.

These are two different hook events in Claude Code, where a hook is a handler that executes automatically at a specific lifecycle point. `Notification` fires when Claude Code sends a notification, so her alert script belongs there as a command hook that reads the event's JSON context from stdin.

`MessageDisplay` covers the second wish. It fires while assistant message text is displayed, as that text streams. It is a display-only event, so Noor should use it for work tied to the displayed text and keep her alerts on `Notification`.